The Organization field on the Claude for Government Account tab names the organization you belong to within your agency's tenant. The field is read-only, and users cannot move themselves from one organization to another. When the value is wrong, the person to ask is your organization's owner, who can pass the request on to a tenant administrator.